In a voice assistant built on the Claude API, dead air before the first word is the complaint; in a chat window it is an empty panel. Both are silence ahead of the first visible output. The levers are streaming, the thinking display, a status line or spoken holding phrase, and having no thinking up front. Expect perceived wait to change more than actual duration, and check whether a display setting holds back the first text.